The constant `anthropic.StopReasonToolUse` serves as the termination check in a manual tool loop written with the Anthropic Go SDK. After each call to `client.Messages.New`, the loop compares `resp.StopReason` with it. A match means the loop runs the tools; a mismatch ends the loop, because any other stop can cut a tool call off. The paused case, `anthropic.StopReasonPauseTurn`, is handled earlier by re-sending the request.

```go
if resp.StopReason != anthropic.StopReasonToolUse {
    break
}
```